Compiling results from many lab notebook entries into a single comparison is slow when done manually, and compiling and validating across tools used to take days. A researcher can hand that job to Claude by connecting a research platform like Benchling. Claude gathers the data from the various entries and sources, compares the experiments, and writes up a finished report in minutes. This use of Claude is called preclinical study analysis.